Knowledge lawyer Sanjay has written instructions for a task his team repeats, and he wants to add them to one of Anthropic's legal plugins so colleagues can run them with a slash command.

In the Claude for Legal repository this is a new skill, and its file goes at:

```
<plugin>/skills/<skill-name>/SKILL.md
```

The file carries the frontmatter that existing skills use, with the fields `name`, `description` and `argument-hint`. Sanjay must keep the description under 1024 characters, because it is the trigger signal. Once added, the skill is invoked as:

```
/<plugin>:<skill-name>
```

One case needs an extra line. If a skill is pure reference material, it is marked this way:

```
user-invocable: false
```